Developers who want to keep the older computer use tool while moving to Claude Fable 5.2 or Claude Mythos 5.2 can do so on only one platform, Amazon Bedrock. Everywhere else, a request to these models fails with a 400 error if it declares `computer_20251124`, and the `computer_toolset_20260801` toolset is the supported route. To use the older tool through the Bedrock InvokeModel API, the request body needs an `anthropic_beta` array that contains `computer-use-2025-11-24`:

```json
{
  "anthropic_beta": ["computer-use-2025-11-24"]
}
```